**Missing the deadline of a Claude Enterprise domain claim**

The deadline in a Claude Enterprise domain claim has a default outcome: with no choice made, the personal account closes and is deleted along with its data, per Anthropic's data retention practices. The user is emailed a download link, except on Claude for Teachers and FERPA-covered accounts. The download excludes artifacts and original uploaded files. The link expires after 24 hours, may work only once, and opens only when signed in to Claude with the same email address. If it has expired or won't open, contact Support; an Owner of the organization may need to reach out on the user's behalf.